**Why two lines of reasoning reveal nothing about cost**

The console of a brewery's batch-planning assistant prints one short sentence of reasoning per step, and its developer concludes that reasoning is nearly free.

That text is a summary. The assistant calls `claude-opus-5-6` on the Claude API with `thinking={"type": "adaptive", "display": "summarized"}`, which gives thinking blocks readable text, and those summaries don't show what the thinking cost. The real numbers are in each response's `usage`. In the Python SDK, `response.usage.output_tokens` holds the output total, and `response.usage.output_tokens_details`, when present, holds `thinking_tokens`.

One brewer's question can take several requests, since the tool loop calls the API again after each tool result, and together they form one assistant turn. To measure a turn, add up both counts across all of its requests. The thinking count is a part of the output total.